A vegetable grower plans harvests about a week out and spraying a few hours out. Before adding a weather plugin to Claude, she wants to know what views it offers and how far ahead each one looks.

The Claude marketplace listing for AccuWeather® names eight widget features: Current Conditions, MinuteCast™, Today/Tonight, Hourly Forecast, Daily Forecast, Historical Weather, Interactive Radar Map and Government Alerts. Two of them come with a stated range. The Hourly Forecast covers 12 hours, and the Daily Forecast covers 10 days. For the grower, a harvest seven days away falls inside the Daily Forecast's window, while this afternoon's spraying falls inside the Hourly Forecast's. A date three weeks out lies beyond both, and an hour-by-hour view of tomorrow evening lies beyond the 12 hours when she checks this morning.